`GetTransactionByHash` is the GraphQL query that the `tres-tx-story` skill in the TRES Finance plugin for Claude Code uses to fetch a transaction. It declares a required `$hash` and an optional `$currency`, passes the user's hash as the `identifier` argument, and limits the result to one. The currency variable is set to `"usd"`. A shortened form, with most requested fields omitted:

```graphql
query GetTransactionByHash($hash: String!, $currency: String) {
  transaction(identifier: $hash, currency: $currency, limit: 1) {
    results {
      id
      identifier
      platform
      timestamp
      success
    }
  }
}
```

Variables: `{ "hash": "<user_provided_hash>", "currency": "usd" }`